# Design note: reading the option lists for signing in with Claude

The discovery document for signing in with Claude (beta, subject to change) publishes lists of supported options. A team configuring an OAuth client should know which lists have one value, which have several, and which show more than a single app receives.

**One value.** `response_types_supported` is `code`, `response_modes_supported` is `query`, and `code_challenge_methods_supported` is `S256`. The flag `authorization_response_iss_parameter_supported` is set to `true`.

**Grants.** `grant_types_supported` holds `authorization_code` and `refresh_token`.

**Client authentication at the token endpoint.** `token_endpoint_auth_methods_supported` contains `private_key_jwt`, `client_secret_post`, and `none`. Twelve algorithms appear in `token_endpoint_auth_signing_alg_values_supported`:

- `ES256`, `ES384`, `ES512`
- `ML-DSA-44`, `ML-DSA-65`, `ML-DSA-87`
- `PS256`, `PS384`, `PS512`
- `RS256`, `RS384`, `RS512`

A public client is the client type that sends no client assertion. Its only client authentication parameter is `client_id`, and it remains free to use a standard authorization request or a pushed one.

**Lists wider than what one app gets.** ID tokens, which identify the person who signed in, have their own algorithm list, separate from the twelve above. `id_token_signing_alg_values_supported` names `ES256` and `RS256`, yet any given app uses just one of the pair. That algorithm is ES256 unless the app is switched to RS256 in the Claude Console. Likewise, `subject_types_supported` names both `public` and `pairwise`, but the `sub` claim delivered to an app is pairwise every time. The subject type `public` and the public client type share a word, and a public client still receives a pairwise `sub`.